**Onboarding note: which thread failed matters**

Welcome to the contracts team. Our reviewer runs on Claude Managed Agents (beta, header `managed-agents-2026-04-01`) with async tools, so the agent starts scripts and those scripts make the tool calls. The primary thread hands documents to subagents, each with a thread of its own. Here is what to know before you debug a failed turn.

Failures come in two families. A stop, such as a refusal or the compaction limit, usually leaves scripts open. They continue with no time limit, and runtime accrues while they work. The other family consists of errors that aren't stops: the server ends the thread's scripts and closes their calls by writing results with `is_error` set to `true`.

You can't sort a failure by seeing `exhausted` as the type of `retry_status` in a `session.error` event. Such an error ends scripts when its cause is that the thread isn't allowed to run or to use its model. It also ends them on a subagent's thread when the Messages API can't accept an image, a document, a URL, or a file.

That last case is the one to watch with contracts. If a subagent's thread gets an `exhausted` error over a document that the Messages API can't accept, that thread's scripts are ended and their calls are closed, so an answer you send for one of those calls has no effect on it.

The primary thread handles the same problem differently. There, an error about an image, document, URL, or file is a stop, so your next message leaves the scripts open and new calls can run. The two causes of `model_request_failed_error` listed on the Managed Agents errors page are also stops on the primary thread. Each one is an `exhausted` error from a model request.